An escape-room puzzle generator has one shared Java helper that reserves 4,000 tokens for Claude to reason in. When the studio adds Fable 5.1 as a second model option, every call through that helper comes back as a 400. The offending line is:

```java
.thinking(ThinkingConfigEnabled.builder().budgetTokens(4000).build())
```

That line sets a fixed thinking budget, and the Claude API has removed fixed budgets on Fable / Mythos 5/5.1/5.2, Opus 4.7+ and Sonnet 5+. Sending `budgetTokens(N)` to any of those models produces a 400. On Claude Opus 4.6 and Claude Sonnet 4.6 the budget is deprecated.

These models use adaptive thinking, in which Claude decides for itself when to think and how much. The Java SDK replacement is:

```java
import com.anthropic.models.messages.ThinkingConfigAdaptive;

.thinking(ThinkingConfigAdaptive.builder().build())
```

If the studio wants to balance cost against quality, it can add an effort level through `.outputConfig(...)` on the same builder.